Omar is building an internal chat bot for his game studio's administrators. When someone has asked for a new integration in the studio's Anthropic organization, the bot shows a yes button and a no button, and Omar needs each button to record the decision.

Two methods on the beta resource `client.beta.organization.connector_requests` in the Anthropic Python SDK cover this. `approve(directory_connector_id)` approves a connector request through POST /v1/organizations/connector_requests/{directory_connector_id}/approve. `deny(directory_connector_id, **params)` denies one through POST /v1/organizations/connector_requests/{directory_connector_id}/deny. Each returns a `BetaConnectorRequest`. Their signatures differ: `approve` takes the ID and nothing else, while `deny` also accepts extra params.

```python
def on_click(client, directory_connector_id, accepted):
    requests = client.beta.organization.connector_requests
    if accepted:
        return requests.approve(directory_connector_id)
    return requests.deny(directory_connector_id)
```

Omar passes his SDK client in as `client`.